`get_credits` is the tool in the FullEnrich plugin for Claude that reports a user's credit balance. FullEnrich's listing advises using it before a paid action, meaning enrichment, reverse email lookup or a search export, all of which consume credits. The tool has a stated limit: it returns a balance, not a cost estimate. Calling `get_credits` shows how many credits are available but does not say how many the next action will use.